Teams on Microsoft Foundry that want cheaper refusal retries with Claude Opus 5.6, or with a Claude Fable or Claude Mythos model, need to check who hosts their offering. Fallback credit, the beta Messages API feature behind those cheaper retries, lists Claude Opus 5.6, Claude Fable 5.2, 5.1 and 5, and Claude Mythos 5.2 and 5.1 when Foundry is hosted on Anthropic. None of them appears for Microsoft Foundry (hosted on Azure), where support is limited to Claude Opus 5.5, Claude Opus 5, Claude Sonnet 5.6 and Claude Sonnet 5.5.